Noor's MCP client lets analysts open data through addresses with a blank to fill in, and she wants suggestions to appear while they type the missing part. She already handles suggestions for prompt arguments but needs a way to point the server at a resource instead.

`ResourceTemplateReference` does this in the Model Context Protocol 2026-07-28 schema. It refers to a resource or a resource template definition, and both of its fields are required: `type`, fixed to `"ref/resource"`, and `uri`, a string holding the URI or URI template of the resource.

The `ref` parameter of a `completion/complete` request, which asks the server for completion options, accepts either this type or a `PromptReference`. Noor sends her template in `uri`; a reference to a plain resource looks like this:

```json
{"type": "ref/resource", "uri": "file:///example.txt"}
```